**Our stack lives on AWS. Is there a way to get Voyage AI embedding models there, and whose listing should I search for?**

Yes. Voyage AI models are offered on AWS Marketplace, and you find them under MongoDB's seller profile, so look for MongoDB as the seller:

https://aws.amazon.com/marketplace/seller-profile?id=c9032c7b-70dd-459f-834f-c1e23cf3d092

For the deployment steps, MongoDB publishes a guide called "Deploy Voyage AI models using AWS Marketplace" at https://www.mongodb.com/docs/voyageai/management/aws-marketplace/.

The Marketplace option exists in addition to the Atlas route, where you create a model API key in MongoDB Atlas and request embeddings through the `voyageai` Python package, the official TypeScript client, or HTTP calls to the Atlas Embedding and Reranking API.